Logging why a Claude API request was refused means reading two values from the response: a category and an explanation. In the Claude Java SDK both are `Optional` values nested inside another `Optional`, so the code unwraps them with `.ifPresent(...)`. The outer object is included when `stopReason()` equals `Optional.of(StopReason.REFUSAL)`, and the method that returns it is `stopDetails()`.

```java
response.stopDetails().ifPresent(details -> {
    details.category().ifPresent(category ->
        System.out.println("Category: " + category));
    details.explanation().ifPresent(explanation ->
        System.out.println("Explanation: " + explanation));
});
```